Before approving a new connection for the office staff, a church operations director scans the tool names for any that mention creating something. In the Planning Center listing in the Claude marketplace, two of the 24 tool names end in `_create`:

```
people_form_submissions_create
people_notes_create
```

Both belong to the `people_` family, and none of the five `groups_` tools has that ending. Each of the two also has a counterpart without the suffix in the same list: `people_form_submissions` and `people_notes`. The director can report those two names to the staff along with the access rule that Planning Center's listing gives, which is that each user connects with their own account, so Claude only sees what their Planning Center permissions allow.